Launch is scheduled for Monday at a real-estate listing writer that serves Claude to agencies. Setup looks finished, but the developer has no evidence yet that conversations are being written to the company's own storage.

Enterprise Frontier Safeguards (EFS), in beta on Claude Models on Google Cloud (Google managed), stores retained prompts and responses in a Cloud Storage bucket in the platform's project. The first EFS request should be a test, sent before any real traffic, and the bucket shows whether it worked. Within a few minutes of the test request, a new file should appear under `slab/`. List that path with the gcloud CLI:

```bash
gcloud storage ls --long --recursive gs://YOUR_BUCKET_US/slab/
```

`YOUR_BUCKET_US` stands for the bucket saved for the `us` region. Once the new file shows up, the developer has confirmed that requests reach the bucket and can begin sending the agencies' traffic.